The backend of a travel itinerary planner is written in TypeScript. Its developer has started hand-coding HTTP calls to reach Claude through the company's Google Cloud project and is tired of assembling endpoint URLs.

A dedicated package does that work. Claude Models on Google Cloud (Anthropic managed) is the Claude API operated by Anthropic and reached with Google credentials, and its TypeScript client ships in `@anthropic-ai/google-cloud-sdk`:

```bash
npm install @anthropic-ai/google-cloud-sdk
```

```typescript
import { AnthropicGoogleCloud } from "@anthropic-ai/google-cloud-sdk";

const client = new AnthropicGoogleCloud();
```

The client is in beta, and the latest release should be used. It builds the endpoint itself from the project, workspace ID and location, so the hand-made URLs can go. The workspace ID comes from `ANTHROPIC_GOOGLE_CLOUD_WORKSPACE_ID` or the `workspaceId` constructor value. The planner then calls `client.messages.create(...)` as it would on the standard client.